**Not sent** is a label that can appear next to a secret in the network secrets list of a Claude Code cloud environment. Network secrets are stored API keys that Anthropic's agent proxy adds to requests for the hosts you list. Beneath the label is a note giving the reason and what to do about it. Keep overlapping hosts in mind as well: when two secrets share a host, the agent proxy sends only one of them.